After registering a customer's Amazon S3 or Google Cloud Storage bucket, a company on Claude Platform points the customer's new workspace at it twice in one Admin API request. The credential used for that create-workspace request must be able to attach storage, and during the Enterprise Frontier Safeguards beta the company consults its Anthropic account team before the attach. The same registered bucket goes into two fields, named `safeguards_storage` and `transcripts_storage`.